**Breakpoint limit for `$.model.complete`**

`$.model.complete`, the Claude Code mods API method for sending a prompt to a model, can carry up to four cache breakpoints in a request, which is the most the Claude API accepts. A breakpoint is a `{ text }` block with `cache: true` that marks how far the start of the request is cached (Claude Code v2.1.292 or later). One breakpoint beyond four comes back as an `api-error` in `r.reason`, where `r` is the call's result.